**Q: I'm new to the Anthropic Python SDK and I need to work with vaults. Where are the basic calls for making one, reading it back, changing it and seeing the ones I have?**

All four are on the beta resource `client.beta.vaults`. `create(**params)` sends POST /v1/vaults. `retrieve(vault_id)` sends GET /v1/vaults/{vault_id}. `update(vault_id, **params)` sends POST /v1/vaults/{vault_id}, so an update uses POST rather than PUT or PATCH. Each of those three returns a `BetaManagedAgentsVault`, the SDK's type for a vault. The fourth, `list(**params)`, sends GET /v1/vaults and returns `SyncPageCursor[BetaManagedAgentsVault]`.

```python
# client is your Anthropic Python SDK client
vault = client.beta.vaults.create(**params)
vault = client.beta.vaults.retrieve(vault_id)
vault = client.beta.vaults.update(vault_id, **params)
vaults = client.beta.vaults.list(**params)
```